**Merging flags with stdin in `ant beta:agents create`**

`ant beta:agents create`, the `ant` CLI command that creates an agent (a beta resource of the Claude API), can take flags and a stdin document in one call. The CLI merges the fields from both, and a flag wins over the document when they overlap.

```bash
ant beta:agents create \
  --name "Researcher" --model '{id: claude-opus-5-6}' <<'YAML'
system: "@./prompts/researcher.txt"
YAML
```

Flags provide the name and model. The quoted `@` path fills `system` with the file's contents. Because such paths can reach any file you can read, use only documents whose origin you trust.